**If I leave `groups` as `{}` in the Claude Code Discord plugin's `access.json`, the bot only works in DMs, correct?**

Correct. An empty `groups` object means the bot is DM-only. The `groups` key in `~/.claude/channels/discord/access.json` lists the guild channels where the bot is active, and each entry is keyed by the channel's snowflake, Discord's numeric ID for that channel, rather than by the guild ID. To activate one channel, give it an entry:

```json
"groups": {
  "846209781206941736": {
    "requireMention": true,
    "allowFrom": []
  }
}
```

Running `/discord:access group add 846209781206941736` enables that channel without hand editing. Threads inherit their parent channel's opt-in, so they need no entry of their own.